An internal service error in Zoom's Windows Meeting SDK is code 6, `SDKERR_SERVICE_FAILED`. Counting down, no memory allocated is 5 (`SDKERR_MEMORY_FAILED`), a failed module load is 4 (`SDKERR_MODULE_LOAD_FAILED`) and a wrong parameter is 3 (`SDKERR_INVALID_PARAMETER`). Incorrect usage of a feature is 2, spelled `SDKERR_WRONG_USEAGE`, and an unavailable feature is 1, `SDKERR_NO_IMPL`. All of them belong to the global `SDKERR_*` table in the Zoom plugin's troubleshooting guide, which spans 0 for `SDKERR_SUCCESS` through 31 for `SDKERR_NOT_IN_MEETING`.